The `--baseline` flag in Anthropic's Eval-Driven Agent Development workshop records an eval score as the baseline, the reference result that future runs show deltas against. It is meant to be passed the first time the eval is run. A second command, `npm run show-baseline`, displays the stored baseline results again at any point.

```bash
npm run eval -- --all --baseline
npm run show-baseline
```